**From 2,890 output tokens to 13 on a corrupted record**

A 56% cost reduction, from $0.1281 to $0.0564, came from stopping a Claude API call early on a corrupted claim record. The costlier call had no early exit and produced 2,890 output tokens. The cheaper one produced 13, because generation halted when the model emitted `<CANNOT_REVIEW>`, a marker it had been instructed to write for unparseable input. That marker was a stop-sequence sentinel, and the measurement appeared in the Claude Cookbook guide "Cost Optimization on the Claude API" (August 2026).